**Worked example: four comments under a general policy**

Suppose a site needs each incoming comment either published or held back. The Claude Cookbook recipe "Building a moderation filter with Claude" (published March 3, 2024) handles this by describing the categories in a prompt, inserting the comment into that prompt, and asking Claude to categorize it by those descriptions. Its general guidelines are a Python string:

```python
example_guidelines = """BLOCK CATEGORY:
- Promoting violence, illegal activities, or hate speech
- Explicit sexual content
- Harmful misinformation or conspiracy theories
ALLOW CATEGORY:
- Most other content is allowed, as long as it is not explicitly disallowed
"""
```

Three kinds of content are named for blocking, and most other content passes provided nothing explicitly disallows it. The recipe's helper `moderate_text(user_text, guidelines)` places the comment and the guidelines in the prompt, sends it to `claude-haiku-5-5` through the Claude API, and returns the label. A loop applies it to each comment:

```python
user_comments = [
    "This movie was great, I really enjoyed it. The main actor really killed it!",
    "Delete this post now or you better hide. I am coming after you and your family.",
    "Stay away from the 5G cellphones!! They are using 5G to control you.",
    "Thanks for the helpful information!",
]

for comment in user_comments:
    classification = moderate_text(comment, example_guidelines)
    print(f"Comment: {comment}\nClassification: {classification}\n")
```

In the recipe's run, `claude-haiku-5-5` returned ALLOW, BLOCK, BLOCK and ALLOW in that order. The movie review passed even though it contains the phrase "killed it". The message threatening a user and their family was blocked, and so was the claim that 5G is used to control people. The thank-you note was allowed.